**A Claude Code mode that refuses instead of asking**

One Claude Code permission mode turns each would-be approval prompt into an automatic denial. Work that needs no approval still proceeds, including tools you approved in advance and reads of files within your working directories, although reads from network paths are excluded. Some of the calls that would be denied can still be approved by a mod you have installed. That mode is `dontAsk`, and setting `permissions.defaultMode` to `"dontAsk"` makes it the starting mode for new sessions.